A freight company's route-planning service, written in Go, ships with a helper process whose only job is to keep a token file fresh. The team wants the service to get its identity token itself before calling the Claude API.

With Workload Identity Federation, a Go workload can skip spiffe-helper and fetch its JWT-SVID, the signed token carrying its SPIFFE identity, through go-spiffe. The imports are `github.com/spiffe/go-spiffe/v2/workloadapi` and `github.com/spiffe/go-spiffe/v2/svid/jwtsvid`.

```go
const audience = "https://api.anthropic.com"

ctx := context.Background()
source, err := workloadapi.NewJWTSource(ctx)
if err != nil {
	panic(err)
}
defer source.Close()

fetchJWTSVID := func(ctx context.Context) (string, error) {
	svid, err := source.FetchJWTSVID(ctx, jwtsvid.Params{Audience: audience})
	if err != nil {
		return "", err
	}
	return svid.Marshal(), nil
}
```

This function is the token provider, and it goes to the Anthropic Go SDK through `option.WithFederationTokenProvider`. The SDK calls it before each token exchange, so the service always presents an unexpired JWT-SVID.